Step 5 of `/ip-legal:takedown --send`, the mode of the ip-legal takedown skill that drafts a §512(c)(3) DMCA notice, is titled "Accuracy and agent authority". It tells Claude to confirm the signer before drafting begins. Three points are checked: who is sending the notice, on whose behalf it is sent, and whether that person has authority to do so. The ip-legal plugin is part of Anthropic's claude-for-legal repository on GitHub.